**MIME type as a second argument to `upload`?**

*I assumed I'd hand the Claude Files API client both the file and a string like "application/pdf" in one call. Rust SDK. Where does that string really belong?*

It belongs on the `Upload`, the value you build before calling the client. The Anthropic Rust SDK sets a file's media type through a `.content_type(...)` call chained onto that value, and `upload` then receives the finished `Upload` alone:

```rust
use anthropic::Upload;

let upload = Upload::from_path("report.pdf").await?.content_type("application/pdf");
let file = client.files().upload(upload).await?;
```

In the first statement, `from_path` is awaited and `.content_type("application/pdf")` follows it, marking the file as a PDF. An upload built from memory with `Upload::from_bytes(bytes, "report.pdf")` gets its media type from the same `content_type()` call.